The `var` key under `inference.credentials.env` (`CMA_INFERENCE__CREDENTIALS__ENV__VAR`) holds a variable name, not a key: it tells a self-hosted Claude Managed Agents server which environment variable contains the long-lived model gateway key. It is required with the `env` supplier. Its counterpart for the `azure` supplier is `inference.credentials.azure.scope` (`CMA_INFERENCE__CREDENTIALS__AZURE__SCOPE`), the scope that the server requests tokens for. Build it from the application ID URI or application ID of the gateway's app registration, then add `/.default`.

```yaml
inference:
  credentials:
    supplier: azure
    azure:
      scope: "<application-id>/.default"
```